**Q: I just want token counts and cost for my Claude Agent SDK runs. Do I need to stand up OpenTelemetry for that? And would the same setup cover my direct Claude API calls?**

You don't need OpenTelemetry for those numbers. Token usage and cost can be read straight from the Agent SDK's response stream, which the guide "Track cost and usage" explains. OpenTelemetry export is the option for when you want traces, metrics, and log events delivered to an observability backend.

For your direct calls, use a different guide. The Agent SDK's export instructions describe telemetry from the Claude Code CLI that the SDK runs. OpenTelemetry for the Claude API and for Managed Agents is covered separately in "OpenTelemetry for the Claude API".